An intern building a library help-desk agent has a handful of short tool definitions and wonders whether hiding most of them until needed would lower the bill.

Tool search on the Claude API does this: tools marked `defer_loading` are deferred, and a search step is added. It pays off when tool schemas run to tens of thousands of tokens. With only a few hundred tokens of schemas, there is nothing to defer and the search step just adds tokens. In the Claude Cookbook's cost eval (August 9, 2026, cached Sonnet at medium effort), deferral raised cost from about $0.050 to about $0.054 per task and scored 8/10 and 9/10, against 10/10 without it. The intern should skip it for now. For a large toolset, the Python pattern below applies, where `tool_search` holds the search tool's definition and `always_on` names the tools left undeferred:

```python
deferred = [tool_search] + [
    ({**t, "defer_loading": True} if t["name"] not in always_on else t) for t in TOOLS
]
```